Class inheritance lets schema classes in the Claude Java SDK share fields without adding depth to the response. With structured outputs, where Claude returns JSON matching a schema, the SDK derives that schema from the class you supply. A subclass's own fields and its inherited fields end up side by side:

```java
static class Base {
    public String a;
}

static class Derived extends Base {
    public String b;
}
```

A schema derived from `Derived` gives output such as `{"a": "hello", "b": "world"}`. The base class gets no nested object of its own.